**How many pull requests does Claude Code Review cover per day? Is there a view for that?**

Yes. Go to claude.ai/analytics/code-review, the organization-wide analytics dashboard for Claude Code's Code Review feature, and look at the section named **PRs reviewed by Code Review**. It shows a daily count of pull requests reviewed over the time range you have selected.

The unit in that section is pull requests. If you want review runs, which matter when a repository's **Review runs** setting is **After every push** and a review runs on each push, check the **Repository breakdown** section on the same page. It lists PRs reviewed, comments resolved, and review runs for each repository.